# Code review: onboarding notes for a Claude Code MCP server

A pull request adds these onboarding steps for connecting the Claude Code documentation server, a hosted Model Context Protocol (MCP) server, with the Claude Code CLI:

```text
1. Clone a real repository first (required).
2. Start claude, then type:
   claude mcp add --transport http docs https://code.claude.com/docs/mcp
3. The server now works in all your projects.
4. To undo: claude mcp remove claude-code-docs
```

**Step 1.** The requirement is overstated. A terminal in any project directory works, including an empty one. The notes do omit a real prerequisite: Claude Code has to be installed and authenticated.

**Step 2.** The order is wrong. `claude mcp add` runs in the terminal, outside a `claude` session, because the server gets configured before the conversation starts. The rest of the line is correct. `--transport http` suits a server hosted at a URL as opposed to a local process. The name `docs` is valid too, since the name is yours to invent and `docs` behaves identically to `claude-code-docs`.

**Step 3.** This is false as written. The command writes to local config, which registers the server for you in the current project only. Availability across all projects requires adding the server at user scope.

**Step 4.** The names don't match. Claude Code refers to a server by the name given at registration, so either remove `docs` or use one name throughout:

```bash
claude mcp add --transport http claude-code-docs https://code.claude.com/docs/mcp
claude mcp remove claude-code-docs
```

The removal prints `Removed MCP server "claude-code-docs" from local config` and a `File modified:` line showing the file it updated.